**Q: Does re-running unchanged code during a Claude eval hill-climb buy anything beyond a fresh reference score? It feels like wasted spend.**

It gives you a second measurement at no extra cost. The no-change control (your Claude-powered app without the candidate change, scored alongside the candidate) also estimates the same-environment flip rate: how often case results flip with no change to code or setup. That rate shows the noise floor. Use it when setting the keep gate, the improvement a change must reach to be kept, and don't place the gate inside the floor. A change whose effect is smaller than the noise floor gets kept or reverted largely by chance.